**I found three places where our code edits history and invalidates Claude's thinking blocks. One big PR?**

Split it into three. A prefix mismatch on the Claude API means the conversation before a replayed thinking block changed, and each cause deserves its own diff followed by a fresh measurement. If two causes are fixed together and the break count moves, you can't tell which fix was responsible. You also can't revert one without reverting the other. Fix the first cause, re-measure, and only then start on the second, repeating until all three are done.